**Q: Where does Claude Code save `/insights` reports? I assume each run overwrites the last one.**

Earlier reports aren't overwritten. Claude Code writes the latest HTML report from `/insights` to this path:

```text
~/.claude/usage-data/report.html
```

It also saves a timestamped copy of each run in the same directory, so previous reports remain alongside the newest one.

They don't stay indefinitely, though. Reports are deleted on the same schedule as the rest of your session data: at startup, Claude Code removes files older than `cleanupPeriodDays`, which is 30 days by default. With the default value, a timestamped report more than 30 days old is removed the next time Claude Code starts.